**My call to the Claude cost report only returned part of the date range and ended with `"has_more": true`. How do I fetch the rest?**

Use the cursor in `next_page`. When the legacy Get Cost Report endpoint (`GET /v1/organizations/cost_report`) returns `"has_more": true`, `next_page` holds an opaque token such as `"page_MjAyNS0wNS0xNFQwMDowMDowMFo="`. Send that value as the `page` query parameter in your next request to the same endpoint, exactly as you received it.

Keep going until `has_more` is false, at which point `next_page` is `null`. A page holds at most `limit` daily buckets, with a default of 7 and a maximum of 31, so longer ranges need several requests. For a new integration, Anthropic recommends `GET /v1/organizations/analytics/cost` in the Usage and Cost Analytics API.